**Q: Our managed devices don't have git. Does that rule out running our own plugin marketplace for Claude Desktop?**

It doesn't. Claude Desktop v1.32352.0 (2026-08-17) added a `url` source for `allowedPluginMarketplaces`, the beta setting in third-party (3P) deployments where admins configure plugin marketplaces. A `url` marketplace is a hosted `marketplace.json` that delivers plugins as zip archives over HTTPS, with no git on the device.

Set `manifestSha256` to pin the exact manifest. That key is required for automatically installed plugins, so include it whenever the marketplace installs plugins for members automatically.